**The `uiState` object in the Claude Agent SDK email agent demo**

`uiState` is the read/write handle for persistent UI state in the undated specification proposed for the Claude Agent SDK email agent demo. Three TypeScript context types carry it in identical form: `ActionContext`, `ListenerContext` and `ComponentContext`. Its `get<T>` method takes a `stateId` and resolves to the state or to `null`, so callers have to handle the `null` case. Its `set<T>` method takes a `stateId` and the data to write, and resolves to nothing.

```typescript
uiState: {
  get<T>(stateId: string): Promise<T | null>;
  set<T>(stateId: string, data: T): Promise<void>;
};
```